**Claude Code 0.2.75 and 0.2.108: messages while Claude works**

Claude Code 0.2.75, released on April 21, 2025, let users press Enter to queue up additional messages while Claude was working. Claude Code 0.2.108 followed on May 13, 2025, and let users send messages to Claude during its work in order to steer it in real time. The earlier version was about queuing, and the later one was about steering.